**Q: I'm new to Windows terminals. I found two different install commands for Claude Code and can't tell which one is mine. Help?**

The right native install command depends on which shell you have open, and the prompt tells you. A prompt showing `PS C:\` means you are in PowerShell. A prompt showing `C:\` with no `PS` in front means you are in CMD.

In PowerShell, install Claude Code with:

```powershell
irm https://claude.ai/install.ps1 | iex
```

In CMD, use this command instead:

```batch
curl -fsSL https://claude.ai/install.cmd -o install.cmd && install.cmd && del install.cmd
```

Look for the `PS` before you paste anything, because each command is written for one shell and produces an error in the other.